# Worked example: refining a search for London fintech companies

This walkthrough applies the Common Room Prospector usage guide, which belongs to the prospect skill of the partner-built Common Room plugin in the GitHub repository anthropics/knowledge-work-plugins. The sequence of events is illustrative, and the rules are the guide's instructions to Claude.

**The request.** A rep writes, "Find fintech companies in London I haven't talked to". The guide lists this wording, like "Find new companies matching our ICP" (ideal customer profile), as likely calling for `ProspectorCompany`, the object type for net-new companies. Claude is told to begin with the criteria the user supplied, here fintech and London.

**A large result set.** Suppose the search matches 500 companies. For large results, meaning 50 or more, the guide says to return the count first. Its sample reply is: "I found 500 results. Want to narrow by size or tech stack?"

**What can be narrowed.** `ProspectorCompany` records accept firmographic filters (company attributes) and technographic filters (technology in use) only. Signal-based, score-based, segment-based and CRM filters belong to `Organization` records, the accounts already in the Common Room workspace, which also support all firmographic filters. Size and tech stack both fit this net-new search, while a score filter would not.

**The follow-up.** The rep adds a company size. The guide has Claude accept this as a filter adjustment rather than a fresh search, so fintech and London stay in place.

**Too few results.** Suppose another refinement leaves fewer than 5 companies. The guide calls this pitfall over-filtering and tells Claude to suggest relaxing one criterion.